**Q: I just installed the `ant` CLI for the Claude API. How are its commands put together, and how do I find out what's available?**

Every `ant` command names a resource first and an action second, with flags at the end. When one resource is nested inside another, a colon joins the two names. The general shape is:

```text
ant <resource>[:<subresource>] <action> [flags]
```

Two ordinary examples list the models and create a message:

```bash
ant models list
ant messages create --model claude-opus-5-6 --max-tokens 1024 ...
```

To discover commands, run `ant --help`, which prints the full list of resources. Once you know the subcommand you want, add `--help` to the end of it to see the flags it takes, for example `ant models list --help`.